A value that a system prompt or system message marks as not to be revealed gets special handling when Claude Opus 5.6 or Claude Sonnet 5.6 summarizes a conversation: the model is told to omit the value and retain the rule that protects it, while user-shared content is allowed in. That handling comes from the default prompt of threshold compaction, the beta `compact_20260112` edit in the Claude Messages API. It disappears once custom `instructions` replace the default, unless they repeat the same directions. With either prompt a summary may hold confidential values, so end users should not see it.